Between posting a `user.message` and opening a stream there is a window in which a Claude Managed Agents (beta) session may already emit events, including fast status transitions. A stream opened afterward never carries them, because it replays no history and no current state. They can be read only by listing the session's events. Opening the connection before sending anything closes that window, and the practice is known as stream-first ordering.